**Can my Java pager detect a mid-download refresh?**

*I want to abort if `dataRefreshedAt` moves while I'm paging through a project report.*

That check would never trigger. In the Usage and Cost Analytics API's beta reports by project and project tag (beta header `analytics-usage-cost-2026-08-24`), every page of a report repeats the first page's timestamp, even though results can change between pages.

The timestamp is useful across two separate requests, such as a grouped report and its total. Different values mean that the data was refreshed between them. Each response carries it beside `data` (`Data` in C# and Go). The API name is `data_refreshed_at`; Java and PHP use `dataRefreshedAt`, and C# and Go use `DataRefreshedAt`.